**How do I choose which Claude Code settings files my Python agent reads?**

Q: My script uses `claude-agent-sdk`. Is there an option that decides which config files on disk get picked up?

A: There is. Set `setting_sources` on `ClaudeAgentOptions`. It takes a list whose items come from the `SettingSource` type, which the Python Agent SDK defines with three possible strings:

```python
SettingSource = Literal["user", "project", "local"]
```

Each string stands for one filesystem-based configuration source, and the list tells the SDK which of those sources to load settings from. This example asks for the user and project sources and leaves local out:

```python
from claude_agent_sdk import ClaudeAgentOptions

options = ClaudeAgentOptions(setting_sources=["user", "project"])
```

Managed policy and certain other inputs are outside this option's control and load independently of it.